**Q: We wanted Claude Code cloud sessions, but our jobs have to run inside our own network. I thought cloud sessions only ran on Anthropic's infrastructure. Are we stuck?**

You aren't. Anthropic-managed infrastructure is the default for Claude Code cloud sessions, and self-hosted environments are the alternative that runs them on your organization's infrastructure. Setup means deploying runners, which is available on Team and Enterprise plans. After that, you start a cloud session and pick your organization's environment. Self-hosted environments are best for exactly your case: cloud sessions that must run inside your network. They differ from Remote Control, which runs Claude on your own machine so that you can steer a session from another device.